A memoir-writing app interviews users over many sessions and shortens the history in its own backend. The summaries devote paragraphs to the assistant's editing advice while flattening a grandmother's phrases into bland paraphrase.

The recommended client-side compaction instruction for Claude Fable 5.1 (compaction replaces a long history with a summary) corrects that balance. After listing six items to preserve, namely problems, options, decisions and constraints, current status, open matters and exact details, it closes with:

```text
Be complete on these even at the cost of length; keep everything else concise. Weight the two voices differently: keep what the user said, asked for, shared, or established carefully and close to their own words; your own explanations and reasoning can be condensed much further, to what they concluded or produced — as long as nothing in the six items above is dropped.
```

The six items may lengthen the summary, and everything else stays brief. Her words remain near their original form, while the advice shrinks to its conclusions, provided that none of the six items is lost.